ArchiveAgent (`POST /v1/agents/{agent_id}/archive`) makes an agent read-only in the Claude Managed Agents beta. An agent is a saved configuration that sessions reference. After the call, sessions that already exist continue, while new sessions cannot reference the archived agent. Archived is the agent's terminal state, and no unarchive operation exists. The Python and TypeScript SDK method is `client.beta.agents.archive`; the Go method is `client.Beta.Agents.Archive`.